**Which thinking mode to pick on Sonnet 4.6, Opus 4.6 and Mythos Preview**

Which mode should a new Messages API integration on Claude Sonnet 4.6 use, given that this model can think against a token budget or decide on its own how much to think? The question also arises on Claude Opus 4.6 and Claude Mythos Preview, the other two models that support both. Choose the mode in which Claude decides, adaptive thinking, written `thinking: {"type": "adaptive"}`. The budgeted alternative is extended thinking, the `"enabled"` type with `budget_tokens`, and it is deprecated.